**Q: `az ad sp create` for Anthropic's CMEK app fails with "already exists". Now what?**

The service principal is already in your Entra tenant, so you only need its `id`. In the Azure Key Vault setup for Claude's customer-managed encryption keys (CMEK), you normally copy `id` from the output of this command:

```bash
az ad sp create --id 8635ae1a-3e5d-44e8-a4ed-e0f614466f87
```

After an "already exists" error, fetch it this way:

```bash
az ad sp show --id 8635ae1a-3e5d-44e8-a4ed-e0f614466f87 --query id -o tsv
```

You can also confirm the service principal in the Azure portal. Go to **Microsoft Entra ID > Enterprise applications**, clear the default application-type filter, and search for `anthropic-cmek-client-us`.